Exploring leads and managing audiences from Claude relies on a group of five tools. Two are named for what they get about a lead: `get_lead_logs` and `get_lead_conversations`. Two more are named for getting an audience and its leads: `get_audience` and `get_audience_leads`. The fifth, `create_audience_from_linkedin_url`, is named for creating an audience from a LinkedIn URL. They belong to the Claude marketplace extension for La Growth Machine, a multichannel sales outreach platform.